# Interview questions on protected resources in the Anthropic Terraform provider

**A resource block never mentions `deletion_protection`. Is it protected?**
Yes, if its type has the argument. `anthropic_skill`, `anthropic_workspace`, `anthropic_federation_rule` and `anthropic_service_account` are examples. The default is `true`, and it holds for imported resources and for those that an earlier provider build created. While it is on, the provider returns an error instead of destroying or replacing the resource.

**Where does the provider look for the value, and why does that matter?**
It reads the value from state, which has two effects. Deleting the resource block doesn't remove the protection, whereas Terraform's own `lifecycle { prevent_destroy = true }` stops guarding a resource once its block is gone. Also, a single apply can't both switch protection off and destroy the resource.

**A teammate plans with `-replace` on a protected resource and sees no errors. Should they apply?**
No. Terraform doesn't inform the provider about replacements forced through `-replace`, `replace_triggered_by` or a tainted resource, so the failure arrives during the apply. By the time the apply stops, it may have destroyed resources that depend on the protected one. Protection has to be turned off first.

**Protection is now off for a service account that uses `create_before_destroy`. What can still go wrong?**
The name can clash. Terraform creates the replacement `anthropic_service_account` first and archives the old one afterward, and two accounts that aren't archived can't have the same name. A strong answer changes `name` in the very apply that replaces the account.